The "space left" meter in an event venue booking assistant counts only what customers type. It reads nearly empty, yet conversations approach the limit. Each request also carries long house instructions, a dozen tools, floor plan images and calendar lookups.

On the Claude API, all of that occupies the context window, the text a model can reference while generating a response. The developer's meter has to cover:

- the system prompt with the house instructions
- the tool definitions
- every message in `messages`, including tool results such as calendar lookups, plus images and documents
- the output Claude generates for the current turn, extended thinking included

Instead of adding these up by hand, the developer can read the `usage` field that every response contains, and call the token counting API to estimate a request before sending it.